`Cannot tell whether the resource exists` is an error from the Anthropic Terraform provider on Claude Managed Agents on Amazon Bedrock (`platform = "bedrock"`). It stops a run that reads or deletes a resource, and it has two causes: the AWS account lacks Claude Managed Agents in `aws_region`, or the Amazon Bedrock project named in `workspace_id` doesn't exist. In both cases the resource remains in Terraform state.